Moving a build from the Simulator to a real device changes which authentication an app should use with Claude. App Attest needs physical hardware, which rules it out for Simulator runs. With the Claude for Foundation Models Swift package (beta), you therefore iterate in the Simulator on a development key through `.apiKey`, then change the `auth:` argument to `.appAttest` once the app is running on a device. The key is for development only, because anyone can extract it from a shipped app.

```swift
let model = ClaudeLanguageModel(
  name: .sonnet5,
  auth: .apiKey(ProcessInfo.processInfo.environment["ANTHROPIC_API_KEY"] ?? "")
)
```